A solo developer is making an agent that maintains a recipe website's repository. Her to-do list includes writing helpers to run commands, open files, patch text, search the code and look things up online.

Claude Managed Agents supplies all of these in `agent_toolset_20260401`, its prebuilt toolset of eight tools:

- `bash` runs shell commands.
- `read`, `write` and `edit` work with files.
- `glob` matches file patterns, and `grep` searches text.
- `web_fetch` retrieves a URL's content, and `web_search` searches the web.

Adding `{ "type": "agent_toolset_20260401" }` to the agent's `tools` array enables all eight. The recommended start is to disable `web_fetch` and `web_search` in `configs` and enable either one only when a job calls for it. In a `cloud` environment, Anthropic runs these tools, so her helper list is covered.